**Q: How can I tell which events a given organization webhook on the Claude API is subscribed to?**

Read its `enabled_events` field. When you call the beta endpoint `GET /v1/organizations/webhooks`, each organization webhook endpoint in `data` includes `enabled_events`, an array of the event types delivered to that endpoint. There are seven possible types in total, and they include `external_key.failed`, `external_key.recovered` and `external_storage.failed`. An endpoint set up for a single type looks like this in the response:

```json
"enabled_events": [
  "external_key.failed"
]
```

Code that reads this array should allow for the other four types as well as the three named here.